Marta maintains a set of configuration files whose validation step downloads schema definitions from json-schema.org and json.schemastore.org. Before handing the repository to a Claude Code cloud session, she considered copying every schema into the repo in case the session couldn't fetch them.

She can skip that work. Each cloud session runs in a cloud environment, which controls network access. With **Limited** network access and the **Allow package managers** checkbox checked, as it is in a new environment, the default allowed domains include these "Schema and configuration" hosts:

* json-schema.org
* www.json-schema.org
* json.schemastore.org
* www.schemastore.org

Marta only needs to confirm that the checkbox is still checked. Organizations with the unified HIPAA configuration applied have their reachable domains documented separately. Cloud sessions are available on Pro, Max, Ultra, and Team plans, and to Enterprise users whose seat includes Claude Code.